**Q: I assumed Claude always draws its own charts. If I have an analytics service connected, will it build a chart from scratch or show me the service's dashboard?**

Claude uses the service's own interface when one fits. If a connected service offers an interactive interface that handles your request, such as an MCP app (an interactive app built on an extension to the Model Context Protocol), that interface is what appears in the conversation.

Custom visuals are the other mechanism. These are diagrams, charts and simple interactive elements that Claude generates from scratch for your question. They fill the gaps when no connector interface fits what you're asking for, so you would see one when your connected service has nothing suited to the request.